**Q: How did Freedom Forever test agent frameworks before picking one?**

The solar installer built a formal benchmark around its hardest problem, which was automating permit submissions on third-party websites. As Anthropic's case study describes it, the team created eight internal mock sites that replicated real-world challenges: simple single-page forms, multi-step workflows, blocking interfaces like cookie consent and pop-ups, iframes, and shadow DOM elements. Freedom Forever ran five iterations per site and compared what each framework submitted against the expected results. Video recordings were used to verify accuracy. The company chose Claude Agent SDK after this testing, and it became Freedom Forever's primary agent framework for production workflows.